Ending up with a scheduled task for claude.ai chat when you wanted a Claude Code cloud scheduled task (research preview, earlier called a routine) can happen in one case: no repository was chosen and a schedule was the sole trigger. Choosing a repository is what makes the task run Claude Code in a cloud session. This rule holds when the **New scheduled task** dialog's **Repository** row reads **Picking a repository makes this a Claude Code task**.